Drug target discovery and prioritisation is the subject of one of the plugins in the Claude marketplace. Someone browsing the marketplace for a plugin concerned with finding potential drug targets and ranking them by priority would arrive at Open Targets, whose listing calls it a platform for exactly those two tasks. Its page has the address claude.com/marketplace/plugins/open-targets.